**Test plan: an expense extractor using structured outputs on Claude Sonnet 5**

The extractor turns receipts into JSON under a schema, using structured outputs on the Claude API. Claude Sonnet 5 follows the behavior of Claude 5.5 and earlier models, and two of those behaviors need tests.

```json
{
  "type": "object",
  "properties": {
    "vendor": { "type": "string" },
    "category": { "type": "string", "enum": ["Office supplies", "Client meals"] },
    "memo": { "type": ["string", "null"] }
  },
  "required": ["vendor", "category", "memo"],
  "additionalProperties": false
}
```

**Test 1: capitalization tolerance.** Feed the parser `"Office Supplies"` and expect it to map to `"Office supplies"`. On these models the capitalization of string `enum` and `const` values isn't guaranteed, in JSON outputs or strict tool use. The change tends to appear in the first letter after a space, and the response finishes with no error or special `stop_reason`. Matching should ignore case:

```python
CATEGORIES = {c.lower(): c for c in ["Office supplies", "Client meals"]}

def normalize(value):
    return CATEGORIES[value.lower()]
```

**Test 2: distinct enum entries.** Assert that no two entries are equal once lowercased. Values that differ only in capitalization should be avoided.

**Test 3: memo survival.** Submit a receipt with a memo and check that it appears. Claude 5.5 and earlier models write properties in schema order, may skip an optional one, and can't come back to it after writing a later property; the request succeeds anyway. The schema above guards against this by requiring every property and allowing `null` for `memo`.

**Test 4: schema shape.** Each property that allows `null` uses one of the 16 union-type parameters permitted per request, so count them. If a future change makes a property optional, assert that it is listed after the required ones.